A technical writer builds a reusable Claude Code skill that checks documentation against a style guide. He wants the skill to report problems and nothing more, and he would prefer that certain tools were simply unavailable while it runs, instead of relying on a written instruction to leave them alone.

Claude Code 2.1.152 added a field for this purpose. Skills and slash commands can set `disallowed-tools` in their frontmatter, the block of settings at the top of the file that defines them. The tools named there are removed from the model while the skill is active.

The scope is the skill's active period, so the field is a per-skill restriction. The writer adds `disallowed-tools` to the frontmatter of his style-check skill and names the tools to remove. A slash command that he writes can use the same field.